An estimator at a machine shop receives a customer's request for a price, with drawings attached, and wants one workflow to carry it from first reading to a draft offer.

The `rfq-to-quote` skill in the Claude for Manufacturing plugin runs that whole chain, from RFQ (request for quote) to quote. It reads the inquiry and its drawings, checks them against what the plant can build, and drafts questions back to the customer. It returns a provisional bid/no-bid, meaning an early recommendation on whether to pursue the job. It then pulls cost history, routings and closed-job actuals, and builds an internal estimating model in Fusion where that is connected. Machine hours are derived per operation, with the basis of each hour labelled. The quote is drafted last, with its cost basis shown, so the estimator can see what the price rests on.